Staying on a Claude 4-generation model is compatible with automatic tool execution, provided the model ID is one of these: `claude-haiku-4-5-20251001`, `claude-sonnet-4-6`, `claude-opus-4-5-20251101`, `claude-opus-4-6`, `claude-opus-4-7`, or `claude-opus-4-8`. Two of the six IDs carry a date suffix. With any of them, an Anthropic SDK can run the agentic loop through its tool runner, which is in beta.